**How much can a buggy grader really distort an eval result? A point or so?**

More than that. In one measured case on a Claude app's eval, a claimed win of +9 points shrank to +3 once the results were re-graded. Two thirds of the apparent gain disappeared under the re-grade.

The grader is whatever scores each eval case, and its errors can inflate an improvement just as this one was inflated. That matters in a cost-reduction search, where a cheaper candidate is adopted only if its held-out score stays within a quality band stated in advance. Audit the grader before trusting a striking result. The +9 to +3 figure is a single measurement, so re-measure on your own eval instead of applying it as a correction factor.